**Q: Once a subagent finishes in the TypeScript Agent SDK, which fields can I count on, and which need a presence check?**

A finished run of the `Agent` tool returns the variant of `AgentOutput` whose `status` is `"completed"`. Its required fields are `agentId`, `content`, `prompt`, `totalToolUseCount`, `totalDurationMs`, `totalTokens` and `usage`. The `content` field is an array of text blocks, each with `type: "text"`, a `text` string and optional `citations`.

Check these optional fields before use: `agentType`, `resolvedModel`, `modelsUsed`, `toolsUsed`, `toolStats`, `worktreePath` and `worktreeBranch`.

```typescript
import type { AgentOutput } from "@anthropic-ai/claude-agent-sdk/sdk-tools";

function summarize(result: AgentOutput) {
  if (result.status !== "completed") return;
  console.log(result.agentId, result.totalDurationMs);
  console.log(result.content.map((block) => block.text).join("\n"));
  console.log(result.toolsUsed ?? []);
}
```